"Anthropic verified" is a label that appears in the Claude marketplace on the listing of a plugin for working with a Cloud SQL for MySQL database. Anyone checking whether that database plugin carries the mark can find it at claude.com/marketplace/plugins/cloud-sql-mysql. The plugin that bears the label on that page is called Cloud SQL MySQL.